# Worked example: activating and attaching an EFS bucket in Python

A platform team scripts its setup of customer-owned storage for Enterprise Frontier Safeguards (EFS, in beta). Its Amazon S3 bucket is already registered as an External Storage, the Admin API's record of a bucket, with the ID `estrg_01SDCCSbTxrXDpWc1phhtcfK`. Two calls in the Python SDK remain.

The first call is activation. It carries no request body:

```python
client = anthropic.Anthropic()

storage = client.beta.organization.external_storage.activate(
    "estrg_01SDCCSbTxrXDpWc1phhtcfK"
)

print(f"status: {storage.status.type}")
```

While this request is running, Anthropic checks the bucket, the bucket's KMS key and the roles for Sealed Safety Data. A full pass prints `status: available`, meaning the bucket can be attached. Should Anthropic refuse the AWS account ID, the bucket name or the region, the call returns a 400 error that has no `error.details.error_code`, and the `message` gives the instructions.

The second call attaches the bucket by updating a workspace, which is `POST /v1/organizations/workspaces/{workspace_id}`:

```python
workspace = client.beta.organization.workspaces.update(
    "wrkspc_01JwQvzr7rXLA5AGx3HKfFUJ",
    inference_data_privacy={
        "safeguards_storage": {
            "type": "external",
            "external_storage_id": "estrg_01SDCCSbTxrXDpWc1phhtcfK",
        },
        "human_review": {"type": "disabled"},
    },
    betas=["efs-2026-10-01"],
)
```

The `safeguards_storage` field corresponds to **Sealed Safety Data storage** in the Claude Console. On success the bucket's status moves to `active`.

The `human_review` entry is there because EFS requires Anthropic Human Review to be off, and an Admin API attach leaves it unchanged. With it disabled, the team's own people review the workspace's Safety Cases.